**Comparison: `subagents.enabled` and `workflows.enabled` in `anthropic_beta_agent`**

In the Anthropic Terraform provider (public beta), the `anthropic_beta_agent` data source reads a Claude Managed Agents agent. Under `multiagent.multiagent_20261001`, two of its blocks have the same attribute names but describe different activities. The `subagents` block concerns spawning session threads, and the `workflows` block concerns starting workflow runs.

| Read-only attribute | Under `subagents.enabled` | Under `workflows.enabled` |
|---|---|---|
| `inline_agents` | Whether the agent can define inline agents when it spawns session threads | Whether a run's plan can define inline agents |
| `predefined_agents` | List of saved agents that this agent can spawn as session threads | List of saved agents that a run's plan can use |

The difference between the columns is who acts. For subagents it is the agent itself, at the point of spawning a session thread. For workflows it is the plan of a workflow run.

The difference between the rows is whether the agent in question is saved. An inline agent is defined during spawning or inside a run's plan, and it is not saved. A predefined agent is a saved agent, and each one in either list is resolved to a specific version.

The two rows also differ in shape. `predefined_agents` is an Attributes List in both blocks. `inline_agents` is a pair of nested blocks named `disabled` and `enabled`, and both members of that pair are empty of attributes, under `subagents.enabled` and under `workflows.enabled` alike.